Getting from an ASM JSON file of cell counting results to a CSV named `flattened_output.csv` takes a load, a flatten and a write. Python's `json.load` parses the file into `asm`, the flattening step produces the DataFrame `df`, and `to_csv` saves it with `index=False`:

```python
with open("asm_output.json") as f:
    asm = json.load(f)

df = flatten_asm(asm, "cell-counting")
df.to_csv("flattened_output.csv", index=False)
```

The middle call is `flatten_asm`, and the sequence is the usage example from the flattening guide of the instrument-data-to-allotrope skill, in the bio-research plugin of anthropics/knowledge-work-plugins.